A research computing group wants its servers, not the researchers' laptops, to decide which credential pays for model requests. Researchers connect with SSH remote sessions in Claude Desktop on third-party (3P), where Claude Code runs on the server, and some sessions are refused because the configured credential kind doesn't work on that host.

Having a launcher on the host start Claude Code fits both needs. Where the host's launcher starts Claude Code, Claude Desktop passes no inference credential and refuses no credential kind. Claude Code uses the credential that the launcher or the SSH account's own environment sets. On Google Cloud's Agent Platform, it can instead use the account's application default credentials.

The group's administrator must make sure that `claudeCodeProcessWrapperEnabled` is `true` on every device, because a device without that setting skips the launcher.